# Handoff Note: Infrastructure Items on the Claude Platform

This note passes four open items from the outgoing infrastructure owner to the incoming one.

**1. Tunnel management scripts need a new endpoint.** MCP tunnels, a research preview, had its management API relocated on June 22, 2026. The old path was `/v1/organizations/tunnels` on the Admin API, and the new path is `/v1/tunnels` on the Claude API. Calls to the new surface used the `workspace:manage_tunnels` WIF scope and this header:

```
anthropic-beta: mcp-tunnels-2026-06-22
```

Our scripts kept working because the previous surface remained available during a migration window. Treat that as temporary.

**2. One vault credential needs a placement decision.** Vaults in Claude Managed Agents hold credentials, and environment variable credentials gained an `injection_location` setting on June 30, 2026. The setting determined where the value was substituted at egress, meaning as the agent's request goes out: into the request headers, the request body, or both. Our ticketing service reads its token from a header, while the reporting service expects one in the body, so the two credentials need different choices.

**3. The deployment watcher can be retired.** From June 30, 2026, Claude Managed Agents webhooks covered the lifecycle of agents, deployments and deployment runs. They can tell us about a paused deployment, a scheduled run that failed or a newly published agent version, which are the three things the watcher polls for.

**4. Rate limits need no request.** On June 26, 2026, Claude API usage tiers became three (Start, Build and Scale), and Claude Haiku and Claude Sonnet limits rose to equal Claude Opus limits at each tier. Most organizations moved up a tier, none lost capacity, and no action was required. Our current numbers are at platform.claude.com/settings/limits in the Claude Console.